A parent organization that has a Claude Enterprise organization qualifies to use more than one identity provider, and so does a parent that has only Claude Console organizations. Anthropic made this capability generally available as part of centralized management, the Claude feature in which a parent organization manages domains, single sign-on and directory sync (SCIM) for the organizations beneath it.